Claude in Chrome has organization-level controls on Team and Enterprise plans. Admins on those plans turn the extension on or off org-wide. They also set site allowlists and site blocklists for it. Anthropic lists these controls among the protections it built for the extension, under the heading "Admins decide for the organization."